**Q: My parser assumes that every Claude reply includes thinking, and it crashed on turn three of a chat. I have adaptive thinking set. Is the API misbehaving?**

The API is working as designed, and the parser's assumption is what needs fixing. Thinking is the work that Claude does before it answers, and it doesn't happen on every request. Under adaptive thinking, Claude determines request by request whether to think at all. A single conversation can therefore mix turns that have thinking with turns that have none. Write your code so that it handles both kinds of turn, and read a thinking block only when one is present.